**Q: A teammate says the self-hosted Agent Proxy is an optional extra we should skip for our Claude Code self-hosted environment. Right call?**

It isn't one of the required parts, but skipping it reverses the recommendation: use one by default, unless its limits rule it out. The self-hosted Agent Proxy is a proxy you run in your network that adds saved credentials to the requests that sessions make.

Weigh three conditions before deploying it. The proxy is in public beta, it needs Claude Tag, and it sends request details to Anthropic. The required parts of Claude Code self-hosting, itself in public beta on Team and Enterprise plans, are the environment, the runners that execute sessions on your hosts, and the sessions themselves.